"Can I keep the built-in tools but drop two of them?" asks a developer whose crossword app uses an assistant to write grid-checking scripts. The work happens entirely in code and files, so the two web tools have no job to do.

Claude Managed Agents (beta) allows this through the `configs` list on `agent_toolset_20260401`, the tool type that enables the prebuilt agent tools. Each item in `configs` names one tool and sets `enabled` to false. In Python:

```python
from anthropic import Anthropic

client = Anthropic()

agent = client.beta.agents.create(
    name="Grid Checker",
    model="claude-opus-5-6",
    system="You write scripts that validate crossword grids.",
    tools=[
        {
            "type": "agent_toolset_20260401",
            "configs": [
                {"name": "web_search", "enabled": False},
                {"name": "web_fetch", "enabled": False},
            ],
        },
    ],
)
```

The `configs` list sits inside the toolset entry, next to `type`. Web search and web fetch are separate tools, `web_search` and `web_fetch`, so each needs its own item.